Some products know in advance roughly what a single task may cost or how long it may take. If such a task is a long-horizon one, with Claude working through many tool calls and choices before a person responds again, it helps to let the model manage its own token spend against a stated allowance. On Claude Platform that need is met by task budgets, an advisory beta feature (header `task-budgets-2026-03-13`) available on models including claude-opus-5-6 and claude-sonnet-5-6.